Managing Zoom Phone outbound calling for a whole account involves four granular OAuth scopes, each completed by an `:admin` or `:master` suffix. Getting the account's countries and regions, or listing its exception rules, uses `phone:read:list_outbound_calling_rules`. Adding an exception rule uses `phone:write:outbound_calling_rule`. Updating either an exception rule or the countries or regions uses `phone:update:outbound_calling_rule`. Deleting an exception rule uses `phone:delete:outbound_calling_rule`. These account-level mappings are in `granular-scopes.md`, the scopes reference of the Zoom plugin for Claude in anthropics/knowledge-work-plugins.